The `pi_threat_model_` tools are a group of three in the Pi Security plugin for Claude, listed on the plugin's Claude marketplace page:

```
pi_threat_model_app_get
pi_threat_model_app_section_get
pi_threat_model_apps_list
```

All three names refer to an app or apps. Two of them are get tools, one for an app and one for an app section, and the third is a list tool that uses the plural `apps`.